A person may notice a Claude model behaving unsafely, or may find that one of Anthropic's safety mechanisms is harming their experience with Claude. Anthropic wants to hear about both situations. The way to raise either one is to send a safety report by email, written so that Anthropic can reproduce what happened. Sufficient detail for replication is what Anthropic asks such a report to include.